A travel planner pulls from two collections: official transit schedules and informal traveler tips. The developer would like answers to credit the schedules while using the tips silently, so she plans to switch attribution on for one group and off for the other in the same call.

The Claude API doesn't allow that mix for `search_result` blocks, the content type that pairs your text with a source and title for citation. Every search result in one request must share the same `citations.enabled` value. The decision covers the whole request.

Defaults matter here. Citations are disabled unless set, so a tip block that leaves out the `citations` field would not match a schedule block that enables it. To get citations, she should give each block from both collections this same setting:

```json
"citations": {"enabled": true}
```

Applying it in one shared conversion function keeps all blocks consistent.